A marine survey company has a Java tool that lists attached files before Claude summarizes dive reports. Some files have no name, so the code checks for `null`. That check needs rewriting once the tool moves to v3 of the Anthropic Java SDK, the release for API version `2026-10-21`.

In v2, `filename()` on `McpResourceFile` returned the value itself, or `null` when there was none. In v3 it returns an `Optional`, Java's container for a value that may be absent, so the test becomes `isPresent()`:

```java
// v2
String filename = file.filename();
if (filename != null) {}

// v3
Optional<String> filename = file.filename();
if (filename.isPresent()) {}
```

The developer should search for three more getters that changed from a nullable value to an `Optional`: `McpResourceFile.mimeType()`, `CredentialSource.detail()`, and `HttpRequest.body()`.